The return value of `generate_tool_call_response()`, a method on the Python SDK's beta tool runner for the Claude API, is a dict of the form `{"role": "user", "content": [...]}` that holds the turn's tool results. Call it while iterating over the runner, only for a message whose `stop_reason` is `"tool_use"`, and test for `None` before touching it. `lookup_order` below is a tool defined with `@beta_tool`.

```python
client = anthropic.Anthropic()
runner = client.beta.messages.tool_runner(
    model="claude-opus-5-6",
    max_tokens=1024,
    tools=[lookup_order],
    messages=[{"role": "user", "content": "Where is order 4417?"}],
)

for message in runner:
    tool_response = None
    if message.stop_reason == "tool_use":
        tool_response = runner.generate_tool_call_response()

    if tool_response is not None:
        print(tool_response["content"])
```